**`MODEL`, `MAX_TOKENS` and `MAX_TOOL_TURNS` in the Kotlin MCP client**

`MODEL`, `MAX_TOKENS` and `MAX_TOOL_TURNS` are the three constants defined for the Kotlin client in the Model Context Protocol (MCP) "Build an MCP client" tutorial. `MODEL` selects `claude-haiku-5-5`, and `MAX_TOOL_TURNS` limits the tool-calling loop to 10 turns. `MAX_TOKENS` is a generous `10_000L` because `claude-haiku-5-5` thinks adaptively unless told otherwise, and the `max_tokens` setting caps thinking plus the reply. The value therefore has to leave room for both.

```kotlin
private const val MODEL = "claude-haiku-5-5"
private const val MAX_TOKENS = 10_000L
private const val MAX_TOOL_TURNS = 10
```